**Q: How does the Claude orchestration mode example discourage subagents from guessing instead of checking?**

Through a system prompt written just for them. In the Python example for the Claude API, each subagent (a small agent loop assigned one subtask) is sent this as `system`:

```python
subagent_system = (
    "You are one agent in a larger parallel fan-out, assigned a single subtask. "
    "Investigate it directly, using bash to check facts rather than guessing, and finish "
    "by calling report_findings exactly once. Return findings, not narration."
)
```

The first sentence sets the role: one worker among many, with one job. The second asks for direct investigation, names bash as the way to confirm facts, and defines the exit as a single call to `report_findings`, the tool that records structured results. The last sentence asks for findings in place of an account of the steps taken.